A technical writer is assembling an onboarding page for new hires who will maintain the team's Zoom Probe SDK integration. She needs the official links and does not want to paste whatever a search engine returns.

The partner-built Zoom plugin for Claude, in the GitHub repository anthropics/knowledge-work-plugins, keeps a Probe SDK Reference Map in its `probe-sdk` skill. Under canonical documentation it gives three addresses:

- Product docs: https://developers.zoom.us/docs/probe-sdk/
- Get-started guide: https://developers.zoom.us/docs/probe-sdk/get-started/
- API reference: https://marketplacefront.zoom.us/sdk/probe/index.html

The map lists the changelog separately, at https://developers.zoom.us/changelog/probe-sdk/. One detail is easy to get wrong when typing links by hand: the API reference is hosted on marketplacefront.zoom.us, while the product docs, get-started guide and changelog are all on developers.zoom.us.